A head of product reviews documents from six managers, each laid out differently, and she loses time hunting for scope and deadlines. She is considering having the team draft with Claude and wants to know what shape the output takes.

The write-spec skill, from Anthropic's product-management plugin, produces a structured product requirements document (PRD) with eight sections:

1. Problem Statement
2. Goals
3. Non-Goals
4. User Stories
5. Requirements
6. Success Metrics
7. Open Questions
8. Timeline Considerations

In a PRD written this way, she finds scope boundaries under Non-Goals, which lists things explicitly out of scope with a brief rationale, and dates under Timeline Considerations, which covers hard deadlines, dependencies and phasing. Her managers start a document by running `/write-spec` with a feature or problem statement.